A pagination cursor in the Claude Platform Compliance API is an opaque string that a client copies from the previous response and never constructs from object IDs. A bad `after_id` or `before_id` returns a 400 `invalid_request_error` whose body depends on the endpoint. The chat and chat message endpoints name the parameter:

```text
Invalid pagination cursor for 'after_id'
```

The Activity Feed echoes the value when it is neither a cursor the API issued nor a well-formed activity ID:

```text
Invalid activity_id format: 'activity_invalid123'
```